**Which dying pod is mine?**

A translation service runs many sessions at once with self-hosted Claude Managed Agents on Kubernetes. One ended session is suspect, and several sandbox pods are shutting down. The operator doesn't want to guess, since killing processes in another session's pod ends that session's work.

She starts by listing the sandbox pods and their nodes:

```bash
kubectl -n cma get pods -l anthropic.com/role=sandbox -o wide
```

For every pod that shows `Terminating`, she prints the session ID from the `fetch` container's log, putting that pod's name in the command:

```bash
kubectl -n cma logs cma-sandbox-x7k2p -c fetch \
  | grep "assigned session"
```

When nothing prints, she adds `--previous` after `fetch` and tries again. A pod that still reveals no ID is treated as belonging to her session. Each pod that matches, or is treated as matching, goes on to have its processes ended.